**How to keep a user informed while Claude is still working**

An interface for a long-running Claude agent needs something to display before the final answer exists. These steps build that display.

1. **Stream the response.** Message streaming returns a Messages API response piece by piece, as server-sent events, while it is generated.

2. **Know when Claude will think first.** Thinking means Claude works through the problem in thinking blocks before writing its answer. Under adaptive thinking, Claude chooses for each request whether to think and how much. Under extended thinking, the manual mode, you fix the amount with `budget_tokens` on every request. Answering with no up-front thinking is possible only on models that allow thinking to be turned off.

3. **Show status text.** Thinking titles are brief status lines, streamed during thinking, that name what Claude is working on. Progress updates are short notes written between tool calls; they come back as text and the reasoning remains hidden. Between those calls, interleaved thinking has Claude consider each result before acting.

4. **Preview tool input cautiously.** Fine-grained tool streaming forwards a tool's input as Claude writes it, and the server does not buffer or check the JSON first. On models later than Claude 5.5, a strict tool's input (one held to the tool's JSON Schema) may come in larger parts or in one piece.

5. **Shorten the first wait.** Message threads send just the new messages with each Messages API request, which improves time to first token, most of all in long conversations.

6. **Handle early endings.** A stream that closes with `stop_reason` `"refusal"` was stopped by streaming classifiers for a possible policy violation. A long response can be continued from its stopping point with Resumable Messages and a resumption token.